A campsite-reservation site's PHP developer is adding return types to wrapper functions that manage Claude's instruction folders through the client's preview path. Following a naming pattern seen in a Python project works for two of the functions, but the revision-related class names can't be found.

The folders are Agent Skills, and PHP is the exception in naming. On SDK releases that dropped the `skills-2025-10-02` header, the beta Skills namespace returns `BetaSkill`, `BetaSkillVersion`, `BetaDeletedSkill`, and `BetaDeletedSkillVersion`. The PHP SDK, from 0.45.0, keeps `BetaSkill` and `BetaDeletedSkill` but calls the two version types `SkillVersion` and `DeletedSkillVersion`.

For wrappers around `$client->beta->skills`, the developer therefore annotates version results with `SkillVersion` and version deletions with `DeletedSkillVersion`. The shapes match those from `$client->skills`. PHP releases before 0.45.0 are typed to the older beta shapes instead.